**Got back `stop_reason: "tool_use"` with three `tool_use` blocks in one Claude API response. Do I pick one?**

Run all three. In the Claude API, `stop_reason: "tool_use"` tells you that Claude wants client tools executed, meaning tools whose code runs in your application. A single response with that stop reason can carry one `tool_use` block or several, so code that reads only the first block misses the other requests. Go through every `tool_use` block, run the tool it names with the arguments it supplies, and format each output as a `tool_result` block. Those results go back to Claude in your next request, and the conversation continues from there.